**Safety Case (EFS)**

A Safety Case is what automated safety monitoring creates for the customer to review when it finds a risk under Anthropic's Enterprise Frontier Safeguards (EFS). Automated safety monitoring is the layer that looks for patterns of misuse across many requests. Customers can read Safety Cases from their cloud storage or through an API, and they can integrate them with security information and event management systems. A Safety Case does not include inputs and outputs.